You entered the account ID, granted verification access, clicked **Verify**, and clicked **Done** in Anthropic's Verification Portal. Whether the work is over depends on why you linked. With an AWS account or a Google Cloud project, one purpose calls for a further step, which is turning on program access for the linked account. That step is needed when you linked for the Cyber Verification Program.